Mei-Ling is building a market research assistant on the raw Messages API. She wants one Claude conversation to hand smaller jobs, such as "look into this competitor", to helper conversations and collect their answers. She has searched the API for a way to delegate, found none, and started sketching her own dispatcher.

The search came up empty because the raw Messages API has no such feature; a developer who wants helpers there has to build them. Anthropic's Agent SDK for Python offers them as a primitive called sub-agents, which are workers that the main agent starts on demand. Two pieces make this work. Mei-Ling describes each worker with an `AgentDefinition`, and the main agent starts one by calling the `Task` tool:

```
Task(subagent_type="...", prompt="...")
```

With those two pieces she can drop the home-made dispatcher.